Project tag edits and removals don't move earlier usage. A project tag is a label on a claude.ai project, made of a key like `cost_code` and a value like `CC-4410`. In Usage and Cost Analytics API reports by project tag (beta, Claude Enterprise organizations only), usage that occurred under the old value remains under it after the value is changed or the tag is removed.